A logistics company publishes a warehouse-lookup plugin from its build pipeline, and the first upload fails with a `409`. Nobody on the team remembers creating it before.

The Plugins API for Claude Enterprise explains the conflict in `error.details`. The code `plugin_name_taken` says the marketplace already holds that name:

```json
"details": {
  "error_code": "plugin_name_taken",
  "plugin_id": "plugin_01Hq3vX8kZcN2mB7pR4tY9wL"
}
```

The `plugin_id` points to the current holder, which a colleague outside the team could have made. Call `GET /v1/organizations/plugins/{plugin_id}` and read `created_by`, which is `null` if no creator is on record. When the holder is the plugin the team intended to update, upload a version with `POST /v1/organizations/plugins/{plugin_id}/versions`. When it is a different plugin, or the error carries no `plugin_id`, choose another name and upload again.